**Q: Isn't "effective settings" in the Compliance API just a dump of whatever our admins last saved? I planned to treat it as a copy of the admin configuration.**

It is not a copy. The Compliance API's Get effective organization settings endpoint reports what is actually in force for one linked organization under your parent organization. To arrive at that enforced state, the platform applies four things:

- Regulatory restrictions, such as HIPAA
- Feature-availability rules
- Defaults for the organization's type
- Dependencies between features

Because of these, the value you read can differ from the value an administrator configured. As one example of a dependency, `code_execution_network_egress_enabled` comes back `false` whenever code execution is off. Label the data in your system as enforced settings for that organization, not as stored configuration.